Sofia, a cloud architect, has a spreadsheet of a dozen services that her company's Claude Tag sessions should reach. Some use fixed tokens, some use passwords, and one uses AWS request signing. She hopes to script all of them.

Most can go through the beta Claude API endpoint Create Bundle Credential, `POST /v1/organizations/claude_tag/bundles/{bundle_id}/credentials`, which adds a secret for an outside service to a Claude Tag Bundle. Its `auth` field accepts four types: `bearer` for fixed headers, `basic` for a username and password, `gcp_service_account_key` for a Google Cloud service-account key, and `oauth2_jwt_bearer` for a signed JWT exchanged for an access token.

Seven other types are managed in claude.ai: `anthropic_oidc`, `aws_sigv4`, `body_param`, `mcp_oauth`, `oauth2_authorization_code`, `oauth2_client_credentials` and `gcp_iap`. Sofia's AWS service falls under `aws_sigv4`, so she handles that row in claude.ai and scripts the rows matching the four accepted types.